# Questions and Answers: Keys, Identity and Network in the Research Desk

These answers concern the Research Desk, the Claude Managed Agents workshop app in anthropics/cwc-workshops whose agents read SEC filings with the `edgartools` library.

**Does the browser ever hold an Anthropic key?**
No. The server resolves the credential, and the browser never handles a key.

**Where does the server find its credential?**
It has four routes: `ANTHROPIC_API_KEY`, `ANTHROPIC_AUTH_TOKEN` (which carries `sk-ant-oat0…` bearer tokens), Workload Identity Federation environment variables, and an Anthropic CLI profile.

**Is `EDGAR_IDENTITY` another secret?**
It is not. This value is the contact string that the SEC requires on automated requests, and it is baked into the agents' instructions when the desk is provisioned.

**What can the agents reach over the network?**
Their environment is a cloud container whose networking is limited to SEC and package hosts. `edgartools` is preinstalled in it.

**How do the agents learn the `edgartools` API?**
The custom Skill `skills/edgartools/SKILL.md` teaches it. It is uploaded through the Skills API at provision time and attached to the analyst agents.

**How is the server run for a long-lived deployment?**
It runs as a container, with an env file passed in:

```bash
docker build -t research-desk . && docker run --env-file .env -p 3100:3100 -v desk-data:/srv/research-desk/data research-desk
```

**Is serverless hosting a target?**
The app is intentionally not aimed at it, because its orchestrator, the component that fans out analyst sessions, is a long-lived in-process watcher.